Anyone checking what a set of brand guidelines was drawn from can find six details per source in the output of Tribe AI's Brand Voice plugin for Claude Cowork. They are the title, the platform, the type (for example AUTHORITATIVE or OPERATIONAL), the date, the key sections that were used, and a confidence level of High, Medium or Low. The plugin's guideline template lays these out as numbered rows in a table called "Appendix: Sources".